After approved changes are written, the user gets a closing report that itemizes them, mentions what stayed the same by the user's choice or was merely flagged, and finishes with a HubSpot reference to the deal. Among the writes it covers are two logged activities: the email goes in as an email activity, and the calendar meeting goes in as a call activity with its attendees. Anthropic's worked deal cleanup scenario for crm-autopilot, a skill in the Small Business plugin, ends this way.